`claude_proj_doc_...` is the ID form of a text project document in the Claude Compliance API. If such an ID does not exist or the document has been deleted, both the document content endpoint and the document metadata endpoint respond with 404, type `not_found_error`, and the message `No project document found with the provided id.` The error is specific to text project documents and does not apply to project files.